When an attestation changed on the **Security posture** page in claude.ai **Organization settings**, where did the record go? As of November 5, 2026, a Claude Enterprise organization could find it through the Compliance API, as part of a beta release of Security posture data. The place that recorded those attestation changes was the Activity Feed.